**I always answer every tool call with a `tool_result`. After adding tool search, my loop answers the `srvtoolu_...` call too and the request fails. Isn't a result required for each call?**

Not for that one. With the Claude API's built-in tool search tool, the search appears as a `server_tool_use` block whose ID starts with `srvtoolu_`. Anthropic's servers run that search, and the outcome is already in the response as a `tool_search_tool_result` block. If you send a `tool_result` for the `srvtoolu_...` ID, the API rejects the request.

Change your loop so that it answers only `tool_use` blocks. For example, if Claude finds `get_weather` and calls it with ID `toolu_01XYZ789`, run that tool and return one `tool_result` for `toolu_01XYZ789`, as in standard tool use.